Noah tests web storefronts and wants Claude to operate a browser. He began listing hover, double-click and close-tab actions one by one, each with its own label.

The Claude Messages API declares these together as the browser toolset: a single `tools[]` entry with `type: "browser_toolset_20260801"`. The entry carries no `name`, and it declares the whole browser tool family. The family's members include `hover`, `double_click`, `close_tab` and `type`. To withhold one, Noah uses the optional `configs` object, which holds overrides keyed by member name:

```json
[
  {
    "type": "browser_toolset_20260801",
    "configs": {
      "type": { "enabled": false }
    }
  }
]
```

The model is served the family's tool with any members disabled via `configs` removed from its schema, so `type` is not offered here. Members that Noah leaves out of `configs` keep their defaults, and whether a member is enabled by default differs per member.